The Exotool plugin for Claude comes with its own connector, the Exotool connector. Getting started takes two steps: the user connects that connector and then signs in. A person who does not yet have an Exotool account can sign up for one on the sign-in page. Exotool is listed in the Claude plugin marketplace as a way to build Progressive Web Apps (PWAs) by describing them.